Exposing an MCP server's tools to a Claude Managed Agents agent takes a tool entry alongside the server declaration, and a shared name links the two. With the Go SDK's beta `anthropic.BetaAgentNewParams`, a server declared as `github` is referenced by that same string:

```go
MCPServers: []anthropic.BetaManagedAgentsURLMCPServerParams{{
    Name: "github",
    URL:  "https://api.githubcopilot.com/mcp/",
}},
Tools: []anthropic.BetaAgentNewParamsToolUnion{
    {OfMCPToolset: &anthropic.BetaManagedAgentsMCPToolsetParams{MCPServerName: "github"}},
},
```

The linking field is `MCPServerName`, and the union variant that carries it is `OfMCPToolset`.